A counterparty has returned an agreement with edits scattered through it. A commercial lawyer at Anthropic needs to find what changed and decide what wording to offer in reply.

Anthropic describes comparing contract versions and recommending fallback language, meaning alternative wording to propose in a negotiation, as time-consuming work. Its legal team built a contract redlining workflow on Claude to handle it. Claude compares document versions in Google Docs and Microsoft 365, highlights the changes, and recommends language from the company's commercial playbook.

The lawyer thus starts with the differences already marked and with playbook wording proposed. As with the other Claude workflows that Anthropic's legal team uses daily, a lawyer reviews the work before anything moves downstream.